**How `reg-feed-watcher` tiers secondary-source items**

The `reg-feed-watcher` skill in anthropics/claude-for-legal sorts regulatory items into materiality tiers, one of which is "Always material". It limits how an item from a secondary source, meaning a commentator or aggregator rather than the regulator, may be ranked. Claude is told not to classify such an item as "Always material" on its own strength, and instead to bump it down a tier until the primary source is located.